**Timing assistant messages on the live stream**

Assigning a time to each streamed assistant message in the Claude Agent SDK for TypeScript takes two steps. A consumer prefers the ISO-8601 value carried on the message, and it uses receive time as the fallback because older emitters leave the value out. Release 0.3.211 put that value on the live stream, matching `SDKUserMessage`, as the `timestamp` field of `SDKAssistantMessage`.